Deactivated organizations are listed on the Readiness page of the Claude for Government tenant admin portal, each with its reactivation status. One condition can hold up reactivation: if an organization's billing account is retired, Anthropic must assign it a new billing account before the organization can be reactivated.